Nothing from your stored content reaches your key management service when Anthropic uses your key. The content stays where it is stored, at Anthropic. The exchange between Anthropic and your cloud does carry something, namely the keys Anthropic encrypts that content with, which your own key wraps and unwraps. Those travelling keys are called data keys, and the arrangement is Anthropic's customer-managed encryption keys (CMEK) feature.